**The `grep -E "relay authenticated|at capacity"` filter**

`grep -E "relay authenticated|at capacity"` is the filter applied to the `tunnel-client` log in a Claude Enterprise MCP tunnel's connection check, and it is identical on Helm and Docker Compose. The Docker Compose form, run in the deployment directory, is:

```bash
docker compose logs tunnel-client | grep -E "relay authenticated|at capacity"
```

A pass has `relay authenticated` lines naming your routes and no `at capacity` line. That output proves neither a current connection nor a correct domain and certificate. Research preview tunnels need release 3.0.0 or later for this check.